**`Blocked by enterprise policy (allowedMcpServers/deniedMcpServers)`**

`Blocked by enterprise policy (allowedMcpServers/deniedMcpServers)` is an `errors` value in the `McpSetServersResult` returned by the TypeScript Agent SDK's `setMcpServers()`. It means policy refused the MCP server, not that connecting failed, and the server isn't in `added`. Either a `deniedMcpServers` entry matches the server, or an `allowedMcpServers` list is set and omits it. Edit the file if the list is in a settings file loaded through `settingSources`. If it's in managed settings, ask your administrators to change it.